**I'm new to Claude Code and tried to connect my phone to my session, but I saw "Remote Control got an unexpected server response". Does that mean the server refused my request?**

It wasn't refused. The Remote Control server accepted the request, but its reply came in a form that the version of Claude Code you have installed couldn't read. Remote Control is the feature that lets the Claude mobile app or claude.ai/code work with a Claude Code session running on your computer.

`Remote Control got an unexpected server response` comes up at one of two points: while the remote session is being created, or while its credentials are being fetched. The remedy starts with exiting Claude Code and running `claude update`.